**Keep disabled: opting out of the unified Claude experience**

Keep disabled is the option in Organization settings > Capabilities that lets a Claude Enterprise admin opt out, for now, of the unified Claude experience, which merges Chat and Cowork into one product on web, desktop, and mobile. The option matters because the unified experience has a default activation date. If admins take no action, it turns on for the organization on the date stated in that organization's general availability email.